**Addressing skill versions by ID in the Anthropic PHP SDK**

A Unix timestamp no longer identifies a skill version in the beta Skills service, because that `version` property disappeared in Anthropic PHP SDK 0.45.0 on 2026-08-31. An `id` beginning with `skver_` addresses the version instead. The `Version*Response` classes gave way to `SkillVersion` and `DeletedSkillVersion` in `Anthropic\Beta\Skills\Versions`. On the Skill object `BetaSkill`, the old `latestVersion` became `latestVersionID`, while `displayTitle`, both as a property and as a `create()` parameter, became `displayName`.

```php
// $version is an Anthropic\Beta\Skills\Versions\SkillVersion
echo $version->id; // skver_…
```